A front-end developer named Aisha is adding a settings area to her company's own web app. The designer wants it to use ONLYOFFICE's interface components, with a form, a confirmation dialog, and text available in two languages. The app runs on React 19.

She can turn to `apps-ui-kit`, a skill in the ONLYOFFICE Developer Tools plugin from the Claude marketplace. The skill is for building React 19 screens in a developer's own web app with the ONLYOFFICE UI kit, whose package is:

```
@onlyoffice/apps-ui-kit
```

Its coverage includes forms, dialogs, side panels, lists, empty states, toasts, theming and translations. Aisha's form and dialog are both on that list, and translations handles the second language. The React version that the skill names, 19, is the one her app already uses.